`headers` is an optional map of strings on a Claude API telemetry destination, the OpenTelemetry endpoint registered with `POST /v1/organizations/telemetry_destinations`. The API attaches these request headers to every delivery it makes to the destination. The usual entry is the collector's authentication header, for example `authorization`. The values are never returned by the API; reading the destination shows just `header_names`.

```json
{
  "headers": { "authorization": "YOUR_COLLECTOR_CREDENTIAL" }
}
```